The case report form (CRF) cannot stand as the sole evidence that someone is in a study, according to the NIH/FDA clinical trial protocol template included in Anthropic's anthropics/healthcare repository. Section 10.1.9.1 says, "It is not acceptable for the CRF to be the only record of a participant's inclusion in the study." Study participation should be captured in the participant's medical record. The reason given is that anyone who accesses the medical record should have adequate knowledge that the patient is participating in a clinical trial.